**Where a webhook body goes in the Anthropic TypeScript SDK (beta)**

For webhooks, the Anthropic TypeScript SDK offers a pair of beta methods that accept a `body` in place of the ID and parameters object common on other resources. No HTTP endpoint is listed for either one, and both are listed as returning `void`. They are named `unwrap` and `parseUnverified`, and they make up the whole of the `client.beta.webhooks` resource, reached from the SDK client `client`.

```ts
client.beta.webhooks.unwrap(body);
client.beta.webhooks.parseUnverified(body);
```